**Deduplicating activations in Agent Skills**

Deduplicating activations is a practice to consider for agents that support Agent Skills. The agent tracks which skills have been activated in the current session. If the model or the user attempts to load a skill that is already in context, the agent can skip the re-injection. This prevents the same instructions from appearing multiple times in the conversation.